### `ROOT`: the project boundary for a file-writing tool

In a Python tool loop on the Claude API, `ROOT` is the directory that a `write_file` tool may write inside. Claude supplies the tool's `path` argument, and that value is untrusted model output. An input that satisfies `input_schema` has a string in `path`, which says nothing about where the string leads. The application resolves the path against `ROOT` and refuses anything that falls outside it before a single byte is written.

```python
from pathlib import Path

ROOT = Path.cwd().resolve()

def confine(path):
    target = (ROOT / path).resolve()
    if not target.is_relative_to(ROOT):
        raise PermissionError("path is outside the project root")
    return target
```